A real-estate market report agent was saved months ago without complaint. This morning a run stopped and sat still, and the developer's script kept waiting for it to try again.

Acceptance at save time is only the first check. A Claude Managed Agents session re-checks the `web_search` and `web_fetch` configuration when it first initializes the tool. If a previously accepted setting is no longer valid, the session emits a `session.error` event and goes `idle`. It does not retry, so waiting changes nothing.

The settings in question sit on the tools' `configs` entries in `agent_toolset_20260401`, such as `allowed_domains` and `user_location`. The script should watch for `session.error` and treat it as needing action. The developer corrects the setting with a session tools update, updates the agent as well, and sends a new `user.message` to continue.